**I assumed an "unblocked" Purview event always means someone removed that one label on its own. Is that right?**

Not always. The Claude Compliance API activity `org_purview_sensitivity_label_updated` records that a Microsoft Purview sensitivity label was added to or removed from the organization's list of blocked labels. Its `action` field is `"blocked"` when the label went onto the list and `"unblocked"` when it came off. A removal can happen in two ways: the label was removed by itself, or it was removed as part of unlinking the tenant. Both produce `"unblocked"`, so that value alone doesn't tell you which case occurred. `action` can also be `"unspecified"`. These activities are returned by `GET /v1/compliance/activities`.